`zoom_events_sessions:write` and `zoom_events_sessions:write:admin` are Zoom classic OAuth scopes that let an app "View and manage event session information", in the words of the Zoom plugin's classic scopes reference in Anthropic's knowledge-work-plugins repository. Eight Zoom Events APIs are tied to each: Create a session, Update a session, Delete a session, Add session reservations, Delete session reservations, Create or update session polls, Create or update session interpreters, and Update session livestream configuration.